An HR partner at an engineering firm has sorted staff into a spreadsheet with one permanent label each, describing how that person thinks about AI. Two months later the labels already look wrong, and several people seem to fit more than one.

Claude Academy's tutorial "Building AI-fluent organizations" explains why. It identifies seven mindsets to look for, where a mindset is what someone believes about AI's abilities, its limits and its place in their work. People often hold several of these mindsets at once, and they move back and forth between them over time. The seven are also a working list, given how fast AI is changing.

One fixed label per person therefore doesn't match the framework. The HR partner can allow several mindsets for each person, expect them to shift, and treat the list of seven as open to change.